An engineering manager at a travel booking company wants Claude to follow the same house conventions in every repository. His plan is to paste one paragraph into dozens of `CLAUDE.md` files and keep the copies in sync.

With Claude Desktop on 3P, the paragraph can live in one place: the configuration key `organizationInstructions`. Its text is appended to each Code session's system prompt, after Claude Code's own. It adds to Claude Code's prompt and does not replace it.

The teams' project files keep working, since `CLAUDE.md` instructions still apply alongside the organization's text. The manager can therefore put company-wide conventions in the key and leave repository-specific guidance in `CLAUDE.md`. The key is always applied, so neither user-level Claude Code settings nor a separately deployed `managed-settings.json` can override it.